**`CLAUDE_CODE_AUTO_COMPACT_WINDOW=200000` for gateways**

`CLAUDE_CODE_AUTO_COMPACT_WINDOW` sets the auto-compact window, which is how full the context window can get before Claude Code compacts the conversation. Set it to `200000` in the environment that starts Claude Code if your LLM gateway rejects requests above 200K tokens, so sessions on every model compact at that boundary. The step is manual because Claude Code can't detect a lower limit enforced by the gateway or the server behind it.

```bash
export CLAUDE_CODE_AUTO_COMPACT_WINDOW=200000
```